**Can I push hooks or a status line to everyone's Claude Code from the Enterprise Admin Console?**

*We already manage Claude Code in the terminal from the console. I'd like every developer to get the same hook without editing files on each laptop.*

Yes. When your organization manages Claude Code in the terminal from the Enterprise Admin Console, the JSON on the console's **Claude Code** page can include two keys: `hooks` and `statusLine`. Each of them runs commands on the developer's own computer. Claude Code treats what you deliver this way as managed settings, so developers are not prompted to approve the commands before they run. The developers need Claude Code 2.1.336 or later for either key to take effect.